A quote, in Claude Commerce Agents (Anthropic's anthropics/commerce-agents repository), is the record returned when price or availability is computed per request, such as a nightly rate for searched dates, a fare for a party size, or a seat. It is not a variant, the record type for one fixed set of option values within a product family. The request's dimensions come in as search filters, and the travel example prices its stays this way. A booking engine that stocks and prices room types separately may still list them as variants of a property.